API keys with access to a Claude Platform workspace can read, use and delete every custom Skill in it. A custom Skill is an Agent Skill you upload yourself, as opposed to one pre-built by Anthropic. The Claude API does not tie such a Skill to an end user, a conversation or a session, so the workspace is the level at which access is decided.